# Troubleshooting: can't link a GitHub organization for Claude Tag

These entries cover the **GitHub** section of **Organization settings > Git providers** (`claude.ai/admin-settings/source-control`), where a GitHub organization is linked to a Claude organization through the Claude GitHub App.

**No accounts are listed, and there is an Enable GitHub integration button under the table.**
The GitHub connector is turned off for your Claude organization, which is why there is nothing to link. Click **Enable GitHub integration** to switch the connector on.

**My organization isn't in the table.**
Single sign-on (SSO) on GitHub may be hiding it. Look below the table for a note that counts organizations hidden this way. Authorize the Claude app for those organizations on GitHub, and they will show up.

**The row has an Authorize SSO button where Link should be.**
Here the organization is visible, but your GitHub token hasn't been authorized for that organization's SSO. Clicking **Authorize SSO** opens github.com so you can authorize it. The link itself still has to be made afterward, once you return to Git providers.

**The Link button is disabled.**
That account can't be linked by you yet. Read the button's tooltip, which gives the reason. One example is that you aren't an owner of that GitHub organization.

**The status reads Needs permissions.**
The app installation has a pending request waiting for approval. Click **Review permissions** to go to github.com and approve it.